**One shared C# helper builds requests for several Claude models and never fills in `Thinking`. Will they all behave alike?**

They won't. In the Anthropic C# SDK, an unset `Thinking` property on `MessageCreateParams` means different things per model:

- **Claude Opus 4.7 and 4.8:** omitting it meant no thinking.
- **Claude Opus 5:** thinking is on by default, so the request runs adaptive thinking, the mode where Claude decides when and how much to think.
- **Claude Opus 5.5, Claude Opus 5.6 and Claude Sonnet 5.6:** thinking is always on.

On Opus 5, Opus 5.5, Opus 5.6 and Sonnet 5.6, sending `ThinkingConfigAdaptive` is equivalent to leaving `Thinking` out. On Opus 4.7 and 4.8 the two differ, so a helper that wants thinking there has to set `ThinkingConfigAdaptive` itself.